**How many skills come with Google Ads Optimizer by Automations.app, and where is it filed?**

The plugin includes 10 skills, and its Claude marketplace listing describes them as instruction-only. In the marketplace, Google Ads Optimizer - Automations.app appears under two categories, Marketing and APIs. Six of the skills named on the listing are google-ads-action-plan, google-ads-audit, google-ads-budget-bidding, google-ads-conversion-qa, google-ads-creative-landing-pages and google-ads-experiments. Together, the skills support the plugin's stated purpose of auditing Google Ads campaigns, validating conversion tracking and prioritizing profitable improvements.